# Troubleshooting: a Claude for Government administrator can open the admin portal but not Claude

**Symptom.** A tenant administrator signs in and uses the admin portal normally, yet cannot use Claude.

**Cause.** The account is in no organization. A tenant's first administrator starts in this state, and so does any administrator added by email address.

**What does not work.** A provisioning rule, which places people by directory group synced through SCIM, does not place an account that is in no organization.

**Fix.** Use a temporary sign-in rule, the kind of routing rule that runs at every sign-in:

1. Add a sign-in rule for the administrator's email domain, pointing at the organization they should join.
2. Have the administrator sign out and sign back in.
3. Remove the rule.

Alternatively, contact Anthropic to place the administrator.

**Side effects of the temporary rule.** While it exists, the rule applies to everyone on that domain who signs in, not only to the administrator. Someone with no account gets one in the rule's organization. A member of another organization whom the directory doesn't manage moves to the rule's organization. Removing the rule afterward reverses neither outcome.

**Who a sign-in rule leaves in place.** An existing person who matches a sign-in rule pointing to a different organization is normally moved at their next sign-in, with two exceptions. Accounts that were created or linked through SCIM are directory-managed, and only provisioning rules move them. A Primary Owner is moved only when they are also a tenant administrator and their organization has another active Primary Owner.